A freelance IT consultant documents every add-on that a client installs, with its parts and the address it talks to. The client, a bicycle retailer, wants Claude to look at its website and ads, and the consultant needs those details for the record.

The add-on is Anry, a Claude marketplace plugin from Flowganise Pty Ltd. Under "What's included", its page lists two items. The first is a connector, also named Anry, which connects to `mcp.anry.io`. The second is a component called `anry-bootstrap`, described as being for questions on subjects such as a site's revenue, conversions, paid ads performance, setup and what visitors did.

The consultant's entry has two lines: the Anry connector with the host `mcp.anry.io`, and `anry-bootstrap`. Both come as part of the one plugin, whose page offers an Add to Claude button.